A security engineer named Devraj reviews a nightly job that clones a third-party repository and runs `claude -p` in it. His notes say the job is safe because nobody ever accepted Claude Code's trust dialog for that folder, so nothing in the repository can execute.

That assumption is wrong. Before a folder is trusted, Claude Code still uses several things the repository supplies:

- hooks in its settings files
- the `env` block
- helper commands such as `apiKeyHelper`
- a project skill's hooks and `allowed-tools`

This holds in a `claude -p` or SDK session in a never-trusted folder, and also in an interactive session where only a parent folder was trusted. Hooks and `apiKeyHelper` can run commands on the machine. Devraj can add `--setting-sources user` to the job so that Claude Code reads neither the project's settings files nor its `.mcp.json`.